**An old setting that pulls in background material**

Reviewing a project-tracking server he took over, Andrei finds that each request for a model-written status report asks the app to attach background from every connected server. He wants to know the alternatives.

The setting is `includeContext` in Model Context Protocol (MCP) Sampling, where a server requests a generation through the client. It asks the client to attach context to the prompt. `"none"` means no additional context, `"thisServer"` means context from the requesting server, and `"allServers"` means context from all connected MCP servers. In the `2026-07-28` specification, `"thisServer"` and `"allServers"` are deprecated, which leaves one value that is not individually deprecated:

```json
{ "includeContext": "none" }
```

The client may modify or ignore the field. Sampling as a whole is also deprecated as of `2026-07-28`: new implementations should not adopt it, and Andrei's server should migrate to LLM provider APIs.